**I run marketing for a small team and we already use Jitter. What would adding the Jitter connector to Claude actually change about how we make videos?**

The Jitter connector, listed in the Claude marketplace, brings Claude into your Jitter files. Its stated purpose is to turn your ideas and context into on-brand motion videos. The workflow has three stages. You begin with a prompt to Claude, which produces a real, editable animation in Jitter. You then polish that animation in Jitter's timeline. Finally, you export it. In practice, a prompt supplies the starting animation, while the finishing and the export stay in the Jitter tool that your team already knows.